# Governed and ungoverned requests in Inference hooks

Inference hooks route certain requests from a Claude Enterprise organization to its AI security server, which answers allow or deny before the model runs. Those requests are called *governed requests*: the inference requests behind a user's conversation or session.

By product, the reach is wide. One hook covers every Claude product in the organization, including but not limited to Claude Code, claude.ai, Cowork, Claude Tag, Claude in Chrome and Claude for Microsoft 365, whether used in Slack, the CLI, a desktop or mobile app, or the web. File checks, a beta capability for some claude.ai uploads, are narrower. They cover neither every upload nor every route by which content reaches Claude.

Being governed doesn't mean that everything in a request is forwarded. The server never receives system prompts or tool definitions, and it might not inspect project documents, project instructions, selected code or saved preferences, which users provide outside a message.

A separate class of model call is not governed at all. Some features that Anthropic runs for the organization call models themselves. The organization gets the results without the transcripts, and nothing from those calls goes to the endpoint. User activity around several of these features is still governed. The features include these:

| Feature | Not sent to the endpoint | Governed |
| --- | --- | --- |
| Claude Approvals (beta) | Evaluation of GitHub pull requests, including custom classifier runs | None listed |
| Claude Security scans (beta) | Hosted scans of connected repositories | A session opened to fix a finding; the Claude Security plugin in Claude Code |
| Code Review (research preview) | Reviews run on GitHub pull requests | A local `/code-review` in Claude Code |
| Smart reports | Calls that build the report | What the user types or uploads when creating one |